**Sign-in for the built-in Microsoft 365 and GitHub servers**

The built-in Microsoft 365 and GitHub servers, MCP servers bundled in Claude Desktop on third-party (3P) deployments, need user credentials. The user signs in from the app, and the tokens are stored encrypted on the device. One exception applies: when the user signs in to GitHub with GitHub CLI, GitHub CLI keeps the token instead. The **Disconnect** option in connector settings signs the user out of the connector, but it does not sign the user out of GitHub CLI.